**Before and after: moving a Python chat history to Claude API compaction**

A language-tutoring app on `claude-opus-5-6` keeps each lesson in a `messages` list and resends it on every call. Lessons run for hours, so the team adopts compaction, a beta feature in which the server summarizes earlier context once input tokens reach a trigger, 150K by default. No manual step starts it. Compaction works on Fable / Mythos 5/5.1/5.2, Opus 4.6+ and Sonnet 4.6+.

*Before.* The app saved one string per reply:

```python
response = client.messages.create(
    model="claude-opus-5-6", max_tokens=16000, messages=messages
)
text = next(b.text for b in response.content if b.type == "text")
messages.append({"role": "assistant", "content": text})
```

*After.* The call and the storage both change:

```python
response = client.beta.messages.create(
    betas=["compact-2026-01-12"],
    model="claude-opus-5-6",
    max_tokens=16000,
    messages=messages,
    context_management={"edits": [{"type": "compact_20260112"}]},
)
messages.append({"role": "assistant", "content": response.content})
text = next(block.text for block in response.content if block.type == "text")
```

The request moved to the Anthropic Python SDK's beta namespace and gained two settings. They share a date but not a spelling: the flag in `betas` separates every part with hyphens, whereas the edit type has one underscore followed by eight digits in a row.

The storage change is the easier one to miss. When compaction happens, the API returns a `compaction` block, and later requests must carry it back. The old line kept only the text, so it would have discarded that block. The new version stores the entire `response.content` list as the assistant turn and computes `text` afterwards, only for display to the student.